**Refusal came back with `category` null and `explanation` null. Bug? Should I retry until they're filled in?**

It isn't a bug, and retrying won't populate them. Some Claude API refusals don't correspond to any named refusal category. In that case both `category` and `explanation` are `null`, and they stay `null` when you send the request again.

This means neither field is a dependable test for whether a request was declined. Use `stop_reason` for that: when it equals `refusal`, take your refusal branch whatever the other two fields hold. Since there is no explanation text to pass along in the `null` case, have your application display a message that you wrote yourself.